A market-research product uses one coordinating agent that hands subtasks to helper agents on Claude Managed Agents. Its activity feed adds a "new helper started" row each time a notification of new parallel work arrives, yet the number of rows exceeds the number of helpers.

The webhook behind the feed, `session.thread_created`, has two triggers in multiagent sessions. It fires when the coordinator opens a new subagent thread, and it also fires when the session's advisor is being consulted. A session that uses an advisor therefore produces events that do not correspond to a new subagent.

The feed should label the event as thread activity and not count each one as a helper. Payloads contain only the event type and resource IDs, so current state comes from fetching the resource. Deduping on the top-level `id` also removes rows caused by repeated deliveries.